`agent.custom_tool_use` is the event that tells a Claude Managed Agents (beta) client to run one of its custom tools. Custom tools are those you declare yourself, using JSON Schema, in contrast to built-in tools that run automatically in the session sandbox. Your client executes a custom tool when this event arrives, instead of doing so inside a request loop as a hand-written Messages API agent would.